**How much does an agent's fixed prompt weigh before a user says anything?**

Before any real user turn is added, an agent on the Claude API already has a fixed part, its system prompt and tool schema, known as the static prefix. To size it in Python, submit both along with a throwaway one-word user message and read back the input token count. The Claude Cookbook's Cost Optimization guide of August 9, 2026 does this with the Anthropic Python SDK method `client.messages.count_tokens`, where `client` is an `anthropic.Anthropic()` instance and the capitalized variables hold the model ID, prompt and tools.

```python
result = client.messages.count_tokens(
    model=MODEL,
    system=SYSTEM_PROMPT,
    tools=TOOLS,
    messages=[{"role": "user", "content": "hi"}],
)
print(f"Static prefix (system + tools): {result.input_tokens:,} tokens")
```